While setting up a desktop agent for a furniture workshop's cut-list program, a developer writes a paragraph explaining that the agent has a sandbox and can touch things only through its tools. She also worries that her workshop instructions might be overwritten.

She need not worry about her instructions. When a Claude API request includes the computer use tool, the API generates a computer use-specific system prompt. It resembles the tool use system prompt but begins:

> You have access to a set of functions you can use to answer the user’s question. This includes access to a sandboxed computing environment. You do NOT currently have the ability to inspect files or interact with external resources, except by invoking the below functions.

That opening already covers her paragraph. As with regular tool use, her own `system` parameter is still respected and goes into the combined system prompt, so the workshop instructions stay there.